Whether documents obtained in US discovery can be put to a given use may depend on a protective order or on Rule 26(c), so the order should be checked. Elsewhere, comparable limits commonly apply and the local rule should be consulted. The point of comparison is the implied undertaking of England and Wales, under which disclosed documents may be used only for the proceedings in which they were disclosed, with limited exceptions. These are claims made by the chronology skill, part of the litigation-legal plugin in Anthropic's anthropics/claude-for-legal GitHub repository.